A product manager at a small studio keeps hearing that her team's mobile video idea is "too unusual" to plan around. She wants to know which kinds of phone apps are recognized starting points before she writes the brief.

The Zoom Plugin can help her place the idea. It is a partner-built Claude plugin for planning, building and debugging Zoom integrations, kept in the anthropics/knowledge-work-plugins repository on GitHub. Its Video SDK skill contains a React Native reference that names four high-level scenarios: a branded mobile collaboration app, a telehealth/support app, a creator/live event companion, and enterprise field collaboration.

Each scenario comes with two short points of guidance, so she can compare her idea against all four quickly. The list is in `partner-built/zoom-plugin/skills/video-sdk/react-native/concepts/high-level-scenarios.md`.